**Q: We're about to move our self-hosted runners to Claude Code v2.1.345. I figured I'd just roll the new image to everything at once. Any reason not to?**

Yes. Before you update Claude Code self-hosted runners to v2.1.345 or later, update a single runner in a test environment first. On that runner, check that a session can do three things: commit, push, and resume.

Then make the changes that match your setup before updating the rest of the fleet. The areas to review are company root certificates, unsaved work, Amazon Bedrock or Google Cloud settings in managed settings, hooks that block tool calls, and wrapper scripts for Claude Code or `git`. The changelog covers other changes, such as those to the sandbox, plugins, and permission rules. Self-hosted environments are in public beta on Team and Enterprise plans.